**I'm new to managing Claude Desktop. My developers keep asking me for server names, and I'd love for the servers to just be listed in the app. How do I do that?**

Use the `sshConfigs` key. It holds a list of named SSH connections, and Claude Desktop shows them in each user's environment picker. Where the key goes depends on how the device got its configuration. If you deliver the Claude Desktop configuration to devices, add `sshConfigs` to that configuration. If users applied the configuration locally, put `sshConfigs` in Claude Code's managed settings instead. SSH remote sessions must already be on, and each connection's hostname has to match an entry in `sshHostAllowlist`, the list of allowed hosts, or Claude Desktop refuses to connect to it.